**Code review question: a colleague put `user_profile_id` inside something called `additionalModelRequestFields` for our Amazon Bedrock `Converse` calls. Shouldn't it be at the top level like everywhere else?**

Your colleague has it right. A user profile ID attributes a Claude request to one of your end customers, and its position depends on the Bedrock API you call. With `Converse`, it goes in the `additionalModelRequestFields` object of the request body:

```json
{
  "additionalModelRequestFields": {
    "user_profile_id": "uprof_011CZkZCu8hGbp5mYRQgUmz9"
  }
}
```

The top-level placement you remember is the rule for `InvokeModel`:

```json
{
  "user_profile_id": "uprof_011CZkZCu8hGbp5mYRQgUmz9"
}
```

Both fragments show only the ID and omit the rest of the body. In either API, drop the ID from requests to Claude Opus 4.1, which doesn't accept one and can fail with a `400`.